**Server `version` with multiple packages (MCP Registry)**

The top-level `version` in `server.json` indicates the overall release version when a Model Context Protocol (MCP) server lists more than one underlying package. Each package entry keeps its own version. This example for the MCP Registry (preview) shows release `1.3.0`, with npm at `1.3.0` and nuget at `1.0.0`:

```json
{
  "version": "1.3.0",
  "packages": [
    {
      "registryType": "npm",
      "identifier": "@my-username/my-server",
      "version": "1.3.0",
      "transport": {
        "type": "stdio"
      }
    },
    {
      "registryType": "nuget",
      "identifier": "MyUsername.MyServer",
      "version": "1.0.0",
      "transport": {
        "type": "stdio"
      }
    }
  ]
}
```